**`limited` vs `unrestricted` in a Managed Agents cloud environment: which one should I default to?**

Go with `limited`, unless your agent has to visit sites that you can't enumerate ahead of time. Both are modes of the `networking` field, which governs outbound network access from the sandbox in Claude Managed Agents (beta).

Under `limited`, the sandbox reaches the hosts in `allowed_hosts`. Setting `allow_package_managers` or `allow_mcp_servers` to `true` grants additional access, to public package registries and code hosts or to the MCP servers configured on the agent.

With `unrestricted`, outbound access is full, apart from a general safety blocklist. That mode carries risks, so review the risks of unrestricted networking before you choose it.